**`container.skills` on a Claude API request**

`container.skills` is where a Skill, a packaged procedure for Claude, attaches to a `messages.create` request. The `container` configuration holds a `skills` array, and each entry in it names a `skill_id` and a `version`. An uploaded Skill uses the type `"custom"`. In this Anthropic Python SDK fragment, `skill` is the object returned by `client.skills.create`. The same request must also enable the code execution tool.

```python
container={
    "skills": [
        {"type": "custom", "skill_id": skill.id, "version": "latest"}
    ]
}
```